The model configuration of a Claude Managed Agents (beta) session is set at creation and lasts for the session's lifetime. It covers the model itself and the `inference_geo` pin, which sits inside the `model` object. `sessions.update()` changes neither, because among the agent-configuration fields it reaches only `tools` and `mcp_servers`. A different model or pin is chosen at create time with a `model` override in `agent_with_overrides`. That override replaces the agent's `model` object in full, so omitting `inference_geo` clears the pin and the session follows the workspace's default inference geo.